`Delta.Text` on an event from the Claude API Go SDK's beta streaming tool runner is empty unless the event is a text delta. That makes an unconditional `fmt.Print(event.Delta.Text)` in the inner loop enough to show Claude's text, since other events contribute nothing to the output. After both loops finish, `runner.LastMessage()` supplies the last message.

```go
for events, err := range runner.AllStreaming(ctx) {
    if err != nil { log.Fatal(err) }
    for event, err := range events {
        if err != nil { log.Fatal(err) }
        fmt.Print(event.Delta.Text) // empty unless the event is a text delta
    }
}
message := runner.LastMessage()
```